**Setup guides written by Claude Opus 5.6 have shell commands sitting flush left, detached from the bullet that introduces them. How do I keep them together?**

When a bullet ends with a code block or a quote, Claude Opus 5.6 can leave that block unindented, and the missing indentation splits one list into pieces. Anthropic's testing found the behavior most often in messages the model wrote through a tool, so check those first if your guides are posted that way.

One line in the system prompt addresses it:

```text
When a quote or code block belongs to a bullet, indent it under that bullet so the list stays one list.
```

Lists stopped splitting in Anthropic's testing once this line was added. Add it only if you see the problem, and in new conversations.